**Q: New to this. How should years, percentages and dollar amounts look in a model built with the dcf-model skill?**

The dcf-model skill in Anthropic's financial-services repository has Claude build discounted cash flow (DCF) models in Excel, and its number formats follow the standards of the xlsx skill, which it uses for all spreadsheet operations. Years are text strings, so a year reads "2024" and never "2,024". Percentages use `0.0%`, with one decimal place. Currency in millions uses `$#,##0`, while per-share values use `$#,##0.00`. Large numbers use `#,##0` with a thousands separator. Units must always be stated in headers, as in "Revenue ($mm)".